The head of a security team at a manufacturer learns that colleagues will soon use an AI assistant in their spreadsheets, slides, documents and email. She wants her team to see exactly what it does in each of those apps, using the company's own systems.

Claude for Microsoft 365 supports this through OpenTelemetry. Enterprise admins can configure OpenTelemetry to stream three kinds of information: prompts, tool calls and document references. The stream goes to the organization's own collector, the destination that receives the data. According to Anthropic, this lets security teams see exactly what Claude does across every app. She asks the company's enterprise admin to set up the configuration and direct it to their collector.